An engineer on a legal research product is writing the rule that lets one deploy job reach the Claude API. To be thorough, she plans to fill in every optional setting and to open access to all workspaces in case it's needed later.

For a Workload Identity Federation rule, which determines the identity tokens that can be exchanged for access, two settings call for restraint. `audience` should be set only when the workloads mint tokens with a custom audience. Her job doesn't, so she leaves it out.

For reach, `workspace_id` is preferred over `applies_to_all_workspaces`. The broader setting is for a rule that must apply to every workspace in the organization. Her job deploys to just one, so her `anthropic_federation_rule` in the Anthropic Terraform provider names it:

```hcl
workspace_id = anthropic_workspace.research.id
```

Here `anthropic_workspace.research` is the workspace resource in the same configuration.